A baby stroller brand has a folder of old tickets that agents already labeled by hand. The developer writing a routing prompt for the Claude API wonders whether they are useful for anything besides testing.

Several can go into the prompt itself. Including sample inputs with their desired outputs is called few-shot prompting, and Anthropic's example ticket routing prompt uses it to improve accuracy and consistency. It first works through one request to show the output format. An `<examples>` tag then introduces further numbered cases, running up to example 9, each pairing an input `<request>` with an output `<summary>` and `<intent>`. A stroller ticket in that pattern:

```text
<examples>
<example 2>
Example 2 Input:
<request>The wheel snapped after a week. Can I swap it for a new stroller?</request>

Example 2 Output:
<summary>The user wants to exchange a broken stroller.</summary>
<intent>Refund/Exchange</intent>
</example 2>
```